**Design note: choosing the boundary for background compaction**

An agent on the Claude API needs to shorten its history without pausing and without invalidating the thinking in recent turns. The chosen mechanism is on-demand compaction (beta `compact-2026-09-04`), which summarizes a leading run of messages into a `compaction` block. The "kept turns" are everything after that run. This note settles where the run ends.

**Decision: the boundary is always the end of a request already sent.** The compaction request repeats that request's `messages` exactly. Two requirements drive this. First, the kept turns have to come directly after the summarized messages. Second, the first kept message cannot be one that the API would merge into the last summarized message. Merging applies to a message with the same role as the last summarized one, and to a `role: "system"` message.

**Constraint: no pending tool call at the boundary.** The API rejects a compaction request when its final assistant turn still lacks its tool result. The agent therefore delivers outstanding results before it picks a boundary.

**Behavior while the summary is being written.** The agent does not wait. It goes on taking turns against the complete, uncompacted history and only appends to it. Nothing already sent is edited during this period.

**Requests after the block arrives.** The agent drops exactly the summarized messages from the front and places the block first. Every request containing the block includes the `compact-2026-09-04` header, just as the compaction request did. None of them includes `output_config.task_budget.remaining`, because that field returns a 400 both on the compaction request and on any request carrying the block.